**Q: My logs show the same first upload call from Claude arriving twice. I was going to cache my response and replay it. Is that right?**

Don't replay it. In the experimental MCP file extension (`io.modelcontextprotocol/files`), the first call of an upload, which carries the file's name, type, size, and digest, can arrive more than once. Your connector's server should respond each time with a new upload target and a new `requestState`.

The target is the URL that Anthropic's servers send the bytes to, and each one points at its own randomly named place in staging. `requestState` is the string that Claude sends back unchanged on the second call so that you can match it to the upload request you issued.